**Server-side tools versus application tools on replay**

Server-side tools (web search, code execution and MCP connectors) are executed by the Claude API itself. If a captured Messages request declares one and the model calls it during a replay, it runs again on the API side. The application's own tools behave differently: resending the request never executes them, because their results are already stored in the captured messages. This distinction matters when recorded conversations are replayed to test preserved thinking, the check that binds thinking blocks to their conversation on models such as Claude Mythos 5.1 and Claude Haiku 5.5.